**`temporality: hypothetical` in clinical-note-extract's FHIR export**

The clinical-note-extract skill (Anthropic's anthropics/healthcare repository) can label a finding `temporality: hypothetical`, one of three timing values alongside `current` and `historical`. The other two map to `Condition.clinicalStatus` in the optional FHIR export, but the skill states that a hypothetical finding has "no native field" in FHIR. It gives two ways to handle the case: omit it, or use a `RiskAssessment` resource.